A systems administrator at a publishing house denied a tool by name in the `permissions.deny` list of a Claude apps gateway policy. Editors using Claude Desktop ask to have it back, so he considers writing a shorter, Desktop-only list that omits it.

That won't work. The gateway derives Claude Desktop's disabled tools from bare tool-name `permissions.deny` entries, meaning entries that name a tool with no scope attached. When the policy's `desktop` block also sets `disabledBuiltinTools`, the gateway serves the union of that value and the derived list. The setting can switch off additional tools in Claude Desktop, but it can't bring back one that `permissions.deny` disabled. For the editors to regain the tool, the bare entry has to leave the policy that matches them.

Setting `disabledBuiltinTools` in a `desktop` block needs Claude Code v2.1.232 or later on the gateway server.